GitHub credentials reach a repository-mounting session in Claude Managed Agents (beta) by two routes. The credential for the GitHub MCP (Model Context Protocol) server lives in a vault, while the mounted repository has its own token in the resource entry. The PHP SDK brings both together, alongside the agent, the environment and `asyncTools: ['type' => 'enabled']`, through the `vaultIDs` and `resources` arguments of `$client->beta->sessions->create`.

```php
$resources = [[
    'type' => 'github_repository',
    'url' => 'https://github.com/org/frontend',
    'mount_path' => '/workspace/frontend',
    'authorization_token' => 'ghp_your_github_token', // repository token
]];

$session = $client->beta->sessions->create(
    agent: $agent->id,
    environmentID: $environment->id,
    asyncTools: ['type' => 'enabled'],
    vaultIDs: [$vault->id], // GitHub MCP credential
    resources: $resources,
);
```